**Needs that point to the citations feature**

Some applications built on the Claude API have users who must check that an answer is accurate. Others rest on authoritative documents that readers should be able to consult. In certain products it is critical to be open about where information comes from, and in others people want to read around a particular fact to get the wider picture. Each of these needs is a strong reason to enable citations, which link Claude's statements to passages in the documents provided.